An escape-room design tool has a config file with one number in it: how many tokens Claude Opus 4.6 may spend working out whether a puzzle chain is solvable. The developer is leaving that setting behind and has started a helper function that turns the number into its new equivalent.

That helper should not be written. On the Claude API, each thinking mode has its own depth control. Extended thinking, deprecated on Claude Opus 4.6, reads `budget_tokens` inside the `thinking` object. Adaptive thinking (`thinking.type` of `"adaptive"`) takes a level in `output_config.effort`, for example `"high"`. The old budget is not meant to be translated into a level. Begin with the level recommended for the model, listed under Recommended effort levels on the Effort page. Then run the tool's own evaluations, here a set of puzzle chains, at different levels and pick from the results.